A GET request whose path begins with `/v1/organizations/tunnels/`, continues with a tunnel ID, and ends with `/certificates/` and a certificate ID reads a single MCP tunnel certificate through the Claude Admin API:

```
GET /v1/organizations/tunnels/{tunnel_id}/certificates/{certificate_id}
```

Code that builds this URL is calling Get Tunnel Certificate. That endpoint is deprecated and scheduled for removal after a migration window, so new work should target `/v1/tunnels` on the Claude API.